**A labeling tool that stores resolution-independent boxes from Claude**

An annotation database keeps every box on a 0 to 1000 scale. Passing that scale on to Claude in the prompt gives poor results, so the conversion belongs in code. In this Python function, `resized_w` and `resized_h` are the image's dimensions after Claude's resize and before padding:

```python
def normalize(box, resized_w, resized_h):
    x1, y1, x2, y2 = box
    return [
        x1 / resized_w * 1000,
        y1 / resized_h * 1000,
        x2 / resized_w * 1000,
        y2 / resized_h * 1000,
    ]
```

The prompt itself should explicitly ask for what Claude handles best, absolute pixel coordinates.